**Libraries and keys for the Claude Cookbook contextual retrieval guide**

The Python guide "Enhancing RAG with contextual retrieval" in the Claude Cookbook (September 13, 2024) relies on `anthropic` to interact with Claude, `voyageai` to generate embeddings, `cohere` for reranking, and `elasticsearch` for BM25 search. The install command is:

```
%pip install --upgrade anthropic voyageai cohere elasticsearch pandas numpy
```

Three environment variables must be set before running it: `ANTHROPIC_API_KEY`, `VOYAGE_API_KEY`, and `COHERE_API_KEY`.